**Building per-tool settings in a typed Claude SDK**

Some Claude SDKs expect typed values where others accept a plain dictionary or hash. To configure a built-in tool such as `bash` or `web_fetch` for Claude Managed Agents (beta) in a typed SDK, build the entry from that tool's own member type. Each built-in tool contributes one member to a union, and the `type` field (`Type` in C# and Go) tells the members apart. That union is the element type of the agent toolset's `configs` array, which C# and Go call `Configs`.